Kwame manages inventory spreadsheets for a wholesaler, and his skill for Claude contains a line telling it to check the data first. A coworker asks what "check" means, and he realizes the line does not say.

Anthropic's "The Complete Guide to Building Skills for Claude" addresses this under the practice "be specific and actionable." It marks "Validate the data before proceeding." as a bad instruction and shows this as the good version:

```markdown
Run `python scripts/validate.py --input {filename}` to check data format.
If validation fails, common issues include:
- Missing required fields (add them to the CSV)
- Invalid date formats (use YYYY-MM-DD)
```

The good version supplies an exact sample command and pairs each common failure with its fix: missing required fields get added to the CSV, and invalid dates use YYYY-MM-DD. Kwame rewrites the line in his `SKILL.md` instructions the same way, naming his own script.